# Worked Example: An Appointment Confirmation in `assist` Mode

A student in a law school clinic needs to confirm a client meeting. The clinic uses the legal-clinic plugin from Anthropic's anthropics/claude-for-legal repository, whose `client-letter` skill takes `appointment`, `doc-request` or `update` as its argument. The student picks the first:

```
/legal-clinic:client-letter appointment
```

Suppose the supervisor has set the pedagogy posture, the setting that decides how much drafting the student does, to `assist`. In that posture the skill tells Claude to produce the letter and flag items for review, and the student learns by reviewing and editing.

Above the letter, and outside it, sits a note meant only for the student:

`[AI-ASSISTED DRAFT — requires review per plugin config supervision step]`

The letter follows this template:

```markdown
Dear [Client],

This confirms your appointment with [Clinic name]:

**Date:** [date]
**Time:** [time]
**Where:** [address / room / or "by phone at [number]"]
**With:** [student name]

**Please bring:** [documents needed — from case notes or leave as prompt
for student to fill]

If you need to reschedule, call us at [clinic phone] at least 24 hours before.

[Student name]
Law Student, Certified Legal Intern
Under the supervision of [Supervising Attorney]
[Clinic name] | [phone] | [hours]
```

The body tells the client when and where to appear (or which number applies to a phone meeting), which student they will meet and what to bring, and it asks for at least 24 hours' notice by phone to reschedule. The closing block is the skill's generic sign-off: the student's name and status, the supervising attorney, and the clinic's name, phone and hours. It must be conformed to the jurisdiction's student practice rule before sending.

The review label may go above the template or in a header the student deletes before sending. The skill treats a label that reaches the client-facing copy as its own failure.